**It's a sandbox, so nothing bad can happen when Claude runs code on a file someone sent me, correct?**

No, risk remains. With code execution and file creation, a bad actor can hide instructions in external files or websites. Those instructions may trick Claude into downloading and running untrusted code in the sandbox, or into reading sensitive data and leaking it through an external network request. The exposed information is what's in Claude's context, such as prompts, projects, data via MCP (Model Context Protocol) and Google integrations. Anthropic recommends monitoring Claude while you use the feature and stopping it if it uses or accesses data unexpectedly. Report issues with the thumbs down function in Claude.